**Q: Is there an Anthropic video that shows Claude Code actually running on Google Cloud? I learn better by watching.**

Yes. "Ship Code Faster with Claude Code on Vertex AI" is a technical webinar on Anthropic's claude.com site, and it is available on demand. It walks through what Claude Code can do and how to set it up on Vertex AI, which is part of Google Cloud. Since you prefer watching, note that the session uses live demonstrations in which Claude Code handles real coding tasks end to end. The featured speakers are Ivan Nardini, Developer Relations Engineer (AI/ML) at Google Cloud, and Roy Arsan of Applied AI at Anthropic.